`scim_directory_sync_actor` and `unauthenticated_user_actor` each describe a distinct origin for an activity in the Claude Compliance API Activity Feed.

| `actor.type` | Meaning | Fields |
| --- | --- | --- |
| `scim_directory_sync_actor` | An identity provider such as Okta, Microsoft Entra ID or JumpCloud pushed a change through SCIM directory sync | `workos_event_id`, `directory_id`, `idp_connection_type` |
| `unauthenticated_user_actor` | The action took place before sign-in completed, as with `sso_login_initiated` | `unauthenticated_email_address`, `ip_address`, `user_agent` |

`idp_connection_type` can be null, and sample values are `OktaSCIMV2` and `AzureSCIMV2`.